Monthly API credits are the Claude Platform credits included with Max, Ultra, and Team plans and deposited into a linked Claude Console organization. They depend on an eligible subscription. Three events end the deposits: canceling the plan, downgrading to a plan that isn't eligible (Free, Pro, and Enterprise plans aren't), or receiving a refund. After any of these, no new credits arrive. Credits already in the organization's balance are not withdrawn, and they remain spendable until their expiry date, which the Billing page in the Claude Console shows.